**Q: Only three matches from my Common Room prospect search. What should happen next?**

Claude should suggest loosening the search. The Prospector usage guide in the Common Room plugin, found in the anthropics/knowledge-work-plugins repository, names over-filtering as one of its common pitfalls. Its instruction reads: "If under 5 results, suggest relaxing one criterion." Three matches falls below that threshold, so the expected response is a suggestion to relax a single criterion. The same threshold appears in the guide's advice on iterative refinement, which says to suggest relaxing criteria if results are fewer than 5.